**Q: I've got a handful of finished Skilljar courses with certificates, plus one I'm halfway through. If I import into Claude Academy, does everything come along exactly as it was?**

Most of it does. Importing from anthropic.skilljar.com into Claude Academy brings over nearly all your courses and all your certificates. The certificates appear in Academy as completion badges and keep their original dates.

Your place inside an unfinished course is the exception: it doesn't carry over. For the half-done course, you can start it again in Claude Academy, or finish it on the old site at least two days before that site closes in early December.